Changing a repository's access level in a Claude Tag Bundle while sending only one list fails with HTTP 400 in the Claude API's beta Update Bundle Repositories endpoint. Suppose the Bundle grants Claude write access to a GitHub repository, and a request adds it to `read_only_repositories` without including `repositories`: the error code is `repository_writable`. In the reverse case, an addition to `repositories` would raise read-only access the Bundle already grants and `read_only_repositories` is missing, which yields `repository_read_only`. Moving a repository takes both lists.